Two founders are sketching their data models at a coworking table. One runs a writing assistant whose customers are individual people. The other resells Claude access to companies. Each wants a record on the API side that stands for "the party I am serving", and they assume that they need different tools.

The same object covers both. In the Claude API, a `UserProfile` is a record of an entity that a platform serves through the API. That entity can be an end-user of the platform's product, as with the writing assistant, or a company that the platform resells Claude access to.

A profile has an ID of the form `uprof_...`. A Messages, Message Batches or token counting request can send that `id` in the `anthropic-user-profile-id` header to attribute the request to the entity. The profile's details are changed with `POST /v1/user_profiles/{user_profile_id}`.